Before her team adopts any add-on for Claude, Sofia, a product manager at a fintech startup, writes an internal note listing every callable function it brings. She needs exact names for the one that links Claude to the team's messaging platform.

The Customer.io connector for Claude exposes nine tools:

```
cio_auth_status
cio_delete_api
cio_feedback
cio_prime
cio_read_api
cio_schema
cio_skills_list
cio_skills_read
cio_write_api
```

Three of them carry the operations on data: `cio_read_api` for reads, `cio_write_api` for writes, and `cio_delete_api` for deletes, kept separate so that each kind can be approved on its own. `cio_skills_list` and `cio_skills_read` give access to skills kept current on the server, and `cio_schema` provides schema lookup. The remaining three are `cio_auth_status`, `cio_feedback`, and `cio_prime`.